PDF support and Citations are two Claude Platform features for working with documents. PDF support lets you send PDFs to Claude so that it can read the text, pictures, charts and tables in them. Citations concerns the answer: Claude's responses about your documents cite the exact passages that support each claim.